Priya leads an engineering group that is about to roll an AI coding assistant out to several teams. Her tech leads keep asking for two things: a model for the instructions file each repository should carry, and a demonstration of writing tests before code with the assistant.

Both are in the appendix, Chapter 08, of Anthropic's guide "Scaling agentic coding across your organization". The appendix opens with an example structure for a project-level CLAUDE.md, a Markdown file of project notes and rules, written for a sample project titled "Project Feline - Cloud Task Scheduler". It then works through test-driven development with Claude Code, using a user authentication system as the subject. That example begins by having Claude Code write the tests, then runs them while they still fail. Priya can give her leads the first example as a template and the second as a walkthrough.